A contractor maintaining a warehouse dashboard MCP App for Claude wants the newest widget copy to take over even when its tool result arrives late. Copies elect the newest by broadcasting a server key (`createdAt`, `seq`) on a `BroadcastChannel`. This TypeScript, where `app` is the `App` instance from `@modelcontextprotocol/ext-apps`, waits 1000 ms for the `toolresult` event and then falls back to client time:

```ts
let resolveServerKey!: (k: { orderKey: number; seq?: number }) => void;
const serverKeyReady = new Promise<{ orderKey: number; seq?: number }>(
  (r) => (resolveServerKey = r),
);

app.addEventListener("toolresult", (params) => {
  const sc = params.structuredContent as { createdAt?: number; seq?: number } | undefined;
  if (sc && Number.isFinite(sc.createdAt)) {
    resolveServerKey({ orderKey: sc.createdAt!, seq: sc.seq });
  }
});

// After connect():
const channel = new BroadcastChannel("my-app-cart-supersede");
function announce() {
  channel.postMessage({ type: "hello", instanceId, orderKey, seq });
  channel.postMessage({ type: "born", instanceId, orderKey, seq });
}

const serverKey = await Promise.race([
  serverKeyReady,
  new Promise<null>((r) => setTimeout(() => r(null), 1000)),
]);
orderKey = serverKey?.orderKey ?? Date.now();
seq = serverKey?.seq;
keyFinalized = true;
announce();
```

The race must come after the `announce()` definition so that `channel` is initialized before `announce()` runs. A `Date.now()` fallback key must be tagged as client-made and never compared with server keys.